`AwsBackend.fromEnv()` is the call that makes the Java SDK's beta client for Claude Platform on AWS read its AWS region from the environment. Without this call, the Java SDK does not consult the environment for a region. The method uses the default AWS Region provider chain, which also checks your AWS config file and EC2 instance metadata. Setting `.region()` supplies the region explicitly instead.